# Design note: why uninstalling Claude Tag behaves differently on Slack Enterprise Grid

Whether Claude stops responding and whether Anthropic deletes Claude Tag's stored data are separate outcomes. Installation changes in Slack show the gap clearly.

**The ordinary case.** A Slack admin uninstalls the Claude app from a workspace. Claude goes silent, and the Claude-side data is deleted just as if an Owner had disconnected the workspace. The app's installation credential for that workspace, the token it uses to read and post, is deleted as well. Bundles stay, since they belong to the organization rather than to a workspace, and routines that members set up in one-to-one direct messages stay too.

**Two installations covering one workspace.** On Enterprise Grid, a workspace can have its own installation and also be included in an org-wide one. If the Grid is connected to Claude and an org-wide installation includes the workspace, uninstalling the workspace's app might not delete the data, and Claude keeps responding. Because the result isn't certain, act on your intent:

- *Want the data deleted:* ask a Slack Org Owner or Org Admin to remove the workspace from the org-wide installation, and uninstall after that.
- *Want the data kept:* leave the workspace's own installation where it is.

**Removing the org-wide installation.** A Grid admin can take the org-wide installation away from the whole grid or from one of its workspaces. Claude stops responding, yet nothing is deleted. Deletion then takes a step in the Claude admin settings: an Owner disconnects the grid, or disconnects a workspace that has its own pairing.